**`platform_service_account_workspace_member_updated`**

In the Claude Compliance API activity feed (`GET /v1/compliance/activities`), `platform_service_account_workspace_member_updated` records that a service account's workspace membership role was updated. The details sit in `updates`, an optional array of objects. Each object has three fields:

- `type`: the membership field that changed, either `"workspace_role"` or `"unspecified"`
- `current_value`: a string
- `previous_value`: a string

The activity also identifies the account and workspace through `service_account_id` and `workspace_id`.